# How to trace MCP tools through a Claude API beta Messages response

An MCP tool shows up in a beta `POST /v1/messages` response in several places. These steps follow one tool across them.

**1. Read the call.** An `mcp_tool_use` block has an `id`, an `input` map, the MCP tool's `name` and a `server_name`.

```json
{"type": "mcp_tool_use", "id": "<id>", "name": "search_issues",
 "server_name": "tracker", "input": {"query": "login"}}
```

**2. Read the outcome.** An `mcp_tool_result` block provides `tool_use_id`, `content` and `is_error`, a boolean whose default is false.

**3. Handle both content shapes.** `content` may be a plain string, or an array mixing text blocks and image blocks. An image returned by the MCP tool has `type: "image"` and a base64 image source in `source`. When an image is left out, a `text` block appears in its place.

```python
content = block["content"]  # parsed JSON, Python
if isinstance(content, str):
    print(content)
else:
    images = [p for p in content if p["type"] == "image"]
```

**4. Recognize the tool after compaction.** A `compaction` block is a summary standing in for earlier messages, and under the compact-2026-09-04 beta its `tool_changes` array can point to tools in different ways. One MCP tool is an `mcp_tool_reference`, identified by `server_name` plus its `name` on that server. A server's complete toolset is an `mcp_toolset_reference`, which needs only `server_name`. The third kind, `tool_reference`, uses the `name` the model calls the tool by, and covers a tool declared in `tools` or defined by an earlier `tool_addition` block. All three references go back to the API unchanged with the block.